**Python examples, please: a request for a linked customer where my company pays.**

The Python SDK offers two forms under Linked billing (a Claude Platform OAuth beta). Leaving out `billing_policy` works on the regular client, while `bill_to` set to `"self"` needs the beta client and beta header:

```python
import anthropic

client = anthropic.Anthropic()

# No billing_policy
message = client.messages.create(
    model="claude-opus-5-6",
    max_tokens=1024,
    messages=[{"role": "user", "content": "Hello, Claude"}],
    user_profile_id="uprof_01HV9Z",
)

# Explicit "self"
message = client.beta.messages.create(
    model="claude-opus-5-6",
    max_tokens=1024,
    messages=[{"role": "user", "content": "Hello, Claude"}],
    betas=["user-profiles-billing-2026-10-01"],
    user_profile_id="uprof_01HV9Z",
    billing_policy={"type": "billing_policy", "bill_to": "self"},
)
```

Both pass `user_profile_id`, which the SDK sends as the `anthropic-user-profile-id` header, so usage still counts toward the customer's profile. If Anthropic has limited your organization to billing customers, the Claude API refuses both calls with `linked_billing_required`.